# Moving an existing Managed Agents project off the cloud environment

A project on Claude Managed Agents that uses `config.type: "cloud"` has Anthropic running its container. Switching to `config.type: "self_hosted"` puts tool execution on infrastructure you control, while tool inputs and outputs keep passing to Anthropic's control plane. The migration touches four things.

**New: the environment.** Create it with the Python SDK, which exposes the call under `client.beta`. The result has an ID of the form `env_...`.

```python
import anthropic

client = anthropic.Anthropic()

environment = client.beta.environments.create(
    name="self-hosted", config={"type": "self_hosted"}
)
```

The config ends at that single key. Pool, capacity and networking sub-fields do not exist for this type, because those matters are handled on your side.

**New: the environment key.** Open the environment's page in the Console and generate a key. It looks like `sk-ant-oat01-...`, and the worker receives it as `ANTHROPIC_ENVIRONMENT_KEY`.

**New: the worker.** This is the process that picks up work and executes tools in your container. Start it with `EnvironmentWorker.run()` from the SDK or with `ant beta:worker poll` from the CLI. Its connectivity is outbound-only: it long-polls Anthropic's work queue, and Anthropic never opens a connection into your network.

**Changed by one value: sessions.** A session points at a self-hosted environment through `environment_id=env_...`, the same way it points at a cloud one, so swap in the new ID.